**MCP `text` and `resource` blocks in the TypeScript client**

`text` and `resource` are two block types that a Model Context Protocol (MCP) tool result can contain. When the TypeScript "Build an MCP client" tutorial (SDK 2.0.0 or higher) converts a result for Claude's Messages API in `toolResultContent`, a `text` block is passed on as a text block. A `resource` block also becomes a text block, but only if the resource holds text, checked with `"text" in block.resource`.

```typescript
if (block.type === "text") {
  content.push({ type: "text", text: block.text });
} else if (block.type === "resource" && "text" in block.resource) {
  content.push({ type: "text", text: block.resource.text });
}
```